**RBAC custom role activity types**

`rbac_role_created`, `rbac_role_updated` and `rbac_role_deleted` are Claude Compliance API activity types for an admin creating, updating or deleting an RBAC (role-based access control) custom role. `rbac_role_assigned` means that an admin assigned a custom role to a principal, and `rbac_role_unassigned` means that an admin unassigned it from a principal. Three further role-related types exist: `role_assignment_granted`, `role_assignment_revoked`, and `primary_owner_transferred`, which marks the primary owner role passing to another organization member. Each can be used in `activity_types[]` on `GET /v1/compliance/activities`.

```
GET /v1/compliance/activities?activity_types[]=rbac_role_assigned&activity_types[]=rbac_role_unassigned
```